`role_assignment_granted` on the Compliance API Activity Feed can represent a plugin share given in claude.ai, and `role_assignment_revoked` can represent one withdrawn there. A share is a Claude Enterprise member giving others access to a plugin of their own. The Plugins API can read shares with `GET /v1/organizations/plugins/{plugin_id}/shares`, but that resource is read-only.